**Q: Our client sometimes takes hours to answer the agent because a person has to look first. I figured the workflow's clock freezes while it waits on us. Correct?**

**A:** The clock keeps going. Each workflow run in Claude Managed Agents (beta) has a lifetime limit, and the agent can set that limit when it starts the run. Any time the run spends waiting on your client is counted against the lifetime. Pausing doesn't freeze it either: a run that sits idle, for example at the session's budget, is still using up its lifetime. Leave it paused long enough and it can end with an `error` result whose type is `timeout_error`, the error for a run that reached its lifetime limit.